**What `subtype: "success"` means on a Claude Agent SDK result**

The `success` subtype on a Claude Agent SDK result message says only that the run ended without an error subtype. It is not, by itself, confirmation that the run produced an answer. When you request structured outputs (JSON validated against your schema), two more checks are needed. Treat the result as a failure if its `is_error` field is `true`, and also if `structured_output` is absent.

```typescript
if (msg.subtype === "success" && !msg.is_error && msg.structured_output) {
  console.log(msg.structured_output);
}
```